A ferry terminal's information desk uses an assistant built on the Claude Messages API to read a departures page that changes through the day. The developer behind it wants a way to skip any stored copy of that page when fetching, and she is comparing the versions of the web fetch tool.

The Messages API lists four web fetch versions: `WebFetchTool20250910`, `WebFetchTool20260209`, `WebFetchTool20260309` and `WebFetchTool20260318`. Anthropic's reference describes `WebFetchTool20260309` as the "Web fetch tool with use_cache parameter for bypassing cached content." That matches her need, because `use_cache` is the parameter for bypassing cached content. The fields listed for the earlier `WebFetchTool20250910` include `allowed_domains`, `max_uses` and `max_content_tokens`, with no `use_cache` among them, so she chooses the 20260309 version.